Grading individual diagnoses cannot show whether an on-call system is working overall, so a team needs measures that look at the whole system week after week. Anthropic's On-Call Kit, in which Claude posts first-pass incident diagnoses for humans to act on, sets three such weekly measures above the score from replaying old incidents. One covers on-call health, one is the rubber-stamp fraction, and one counts each "bad change escaped". The kit lays them out in its replay evaluation document, `eval/replay.md`, in the anthropics/oncall-kit repository.